**Holding replies and declines in the inbox-manager skill**

The inbox-manager skill in Anthropic's Small Business plugin covers two cases where the owner cannot give a customer what was asked. For a question that can't be answered yet, Claude is to say so in a holding reply, a short note promising a proper answer later, because "A holding reply that is honest beats a confident wrong one." For declining work, the reply is short and honest and refers the customer on when possible, since small markets remember both the no and the referral. The decline example:

```
Hi Pete,
Commercial refrigeration isn't something we're certified for. Basin Cooling
handles it — ask for Teri.
Thanks, Ray
```